**Does the desktop policy reach Claude Code on each laptop?**

Priya runs IT for an architecture firm. She pushed an organization policy to Claude Desktop, then learned that some laptops also carry separate administrator settings for Claude Code. She planned to inspect each machine to see which set wins.

Claude Desktop does this inspection itself. It checks whether Claude Code managed settings, the administrator-supplied settings for Claude Code, replace the Claude Desktop policy on the device. Each time Claude Desktop starts Claude Code on the device for a session in the Claude tab or the Code tab, it asks Claude Code whether it applies the managed policy values that Claude Desktop sent.

The check requires Claude Desktop 5.1231.0 or later, so Priya should first confirm that version on the laptops. Sessions over SSH and Code sessions in WSL have their own check.